# Dry-run script: rehearsing BAA acceptance on Claude Platform on AWS

Enabling HIPAA readiness on Claude Platform on AWS can't be reversed, even by an administrator. This script has one person read questions aloud while the administrator answers, before anyone accepts Anthropic's Business Associate Agreement (BAA).

**Part 1: Are we allowed?**
- Is the person at the keyboard signed in to the Claude Console with the Admin role?
- Does the organization hold an active private offer?
- Is it free of any Zero Data Retention (ZDR) arrangement?

All three must be yes to enable it through the **HIPAA compliance** card.

**Part 2: Have we read enough?**
- Did we compare our features with the feature eligibility table?
- Did we read the list of what HIPAA readiness does not cover?
- Did we go through the HIPAA Implementation Guide (trust.anthropic.com/resources), which gives requirements, covered features and what to confirm with our Anthropic account representative?

**Part 3: Who gets the record?**
- Who reads the mailbox entered during account setup? Anthropic emails the acceptance record there.
- Should a second person get a copy? One more address can be entered, only before accepting and only in the same domain as the setup address.
- Is the setup address with a public email provider? If so, no second address can be added.

**Part 4: What happens right afterward?**
- Does any workspace have a customer-managed encryption key? In that case the email might not be sent, so the administrator downloads the BAA from the card after accepting.